### Invalid `#[Constrained]` arguments in the Anthropic PHP SDK

`#[Constrained]` is an attribute placed on the properties of a `StructuredOutputModel` in the Anthropic PHP SDK. Version 1.21.0 (2026-12-14) changed what happened when the attribute had invalid arguments. If the property's value was not an array, `fromArray()` no longer threw because of the faulty attribute. One path kept failing: building the schema from the class still threw. The change came with the performance fix that limited class lookups in `fromArray()` to array values.